"Analysis is AI-generated — please confirm all outputs" is the warning that must come first in the closing section of an S&P Global earnings preview. Below it, each unique claim from the report gets one row giving its Ref #, Fact, Value, and Source & Derivation. Subheading rows with the `appendix-group` class divide the rows into Quarterly Financials, Valuation, Transcript Claims, Estimates & Consensus, News & Analyst Commentary, and Stock Performance. That closing section is the Appendix defined by the earnings-preview-beta skill's report template.